An advisor has taken over a retiring colleague's clients and suspects some accounts have drifted. One client may have let sale proceeds sit idle, and another seems to hold a great deal of a former employer's shares.

The BlackRock Advisor Center connector for Claude can flag such conditions, which its marketplace listing calls triggers. The examples it gives are excess cash, concentrated stock, fund concentration, and unintended exposures.

Two of the listing's suggested prompts match these accounts. For the employer shares, the advisor can ask, "Is this portfolio too concentrated in any single stock or sector?" For the idle money, the prompt is "Is this portfolio holding too much cash, and what if I put it to work?" The connector identifies triggers through objective analytics, according to the listing, and it does not recommend or place trades.